**Q: I'm new to Claude Code plugins and want a little script to run for the Write tool without creating a separate hooks file. What does that look like inside `plugin.json`?**

Give the `hooks` field an object instead of a file path. The object nests three things: an event name, a matcher, and a list of hook actions. This is the example from the plugin-dev manifest reference:

```json
{
  "hooks": {
    "PreToolUse": [
      {
        "matcher": "Write",
        "hooks": [
          {
            "type": "command",
            "command": "bash ${CLAUDE_PLUGIN_ROOT}/scripts/validate.sh",
            "timeout": 30
          }
        ]
      }
    ]
  }
}
```

`PreToolUse` is the event name, and `"Write"` is the matcher. The inner `hooks` array lists the actions. Here it holds one action of type `command`, which runs `validate.sh` with a `timeout` of 30. `${CLAUDE_PLUGIN_ROOT}` is the portable path reference that plugins use.